The Claude GitHub App (https://github.com/apps/claude) is the thing to install when a repository is missing from the list that appears after you click **Add** on the **Claude Ship** page during PR Steward setup. PR Steward is the Claude Code feature that watches GitHub pull requests. Open **Organization settings > Git providers** at https://claude.ai/admin-settings/source-control, install the app on your GitHub organization, and include the missing repository.